**Q: A teammate says that if a paused Claude response has no resume token, the turn is dead and we should throw it away. True?**

No. With Resumable Messages (a Claude API beta, header `resumption-2026-10-08`), a response can stop without a resumption token, and a turn in that state can still be continued. Anthropic's Resumable Messages troubleshooting guide covers how.

What you do next depends on `stop_reason`. A value such as `end_turn` means that the turn ended. With `max_tokens`, `server_timeout` or `pause_turn`, `stop_details.resumption` holds a type other than `available`, such as `unavailable`. A response that stops with `model_context_window_exceeded` is also handled as a no-token case.

Two stop reasons call for caution. At `refusal`, don't run the response's tool calls. At the rare `schema_enforcement_failed`, discard the response and skip its tool calls too.